Creation, update and archival each get a timestamp and an actor ID on a Claude API federation rule, the authorization rule that binds an external OIDC identity to Anthropic. Creation is covered by `created_at` and `created_by_actor_id`. Updates are covered by `updated_at` and `updated_by_actor_id`, and archival by `archived_at` and `archived_by_actor_id`. These six fields appear in the example response of `GET /v1/organizations/federation_rules/{federation_rule_id}`, the beta endpoint called Get Federation Rule.